Choosing a model for a new HR onboarding assistant, a solo developer worries that a cheaper option won't hold the whole employee handbook. Size turns out not to separate the current Claude lineup: Claude Fable 5.2, Claude Opus 5.6, Claude Sonnet 5.6, and Claude Haiku 5.5 all offer a 1M-token context window and 128K max output.

What sets the three non-Sonnet models apart:

| Model | Input / output per MTok | Adaptive thinking | Default effort | Knowledge cutoff |
| :-- | :-- | :-- | :-- | :-- |
| Claude Fable 5.2 | $8 / $40 | Always on | `high` | June 2026 |
| Claude Opus 5.6 | $4 / $20 | Always on | `medium` | October 2026 |
| Claude Haiku 5.5 | From $0.10 / $0.50 | Yes | `medium` | June 2026 |

MTok means one million tokens. Adaptive thinking lets the model decide how much to think, steered by the effort parameter, whose Claude API default is shown. The developer can weigh price, thinking, and recency.